**Q: Uh oh, my TypeScript app just printed `CLAUDE_SDK_CAN_USE_TOOL_SHADOWED`. Did I break something? Do I have to fix it?**

You may not need to change anything. In the TypeScript Claude Agent SDK, that warning means some tool calls can be approved without reaching your `canUseTool` callback, the function that handles calls needing approval. If the callback already receives every call you want to check, leave your configuration as it is.

Otherwise, read the warning's text to find the option that approves those calls. Text starting with `canUseTool will not be invoked: permissionMode 'bypassPermissions'` points to that permission mode. Entries listed after `canUseTool will not be invoked for:` point to `allowedTools` entries that are only a tool name, such as `"Read"`.